Lift maintenance records at a ski resort live on a machine inside the resort's private network. An engineer there has put an MCP server in front of them, so that Claude can look up service dates as tool calls. It works from her desk. The trouble is that the server has no public address, and she has been sketching a proxy of her own to reach it from outside.

MCP tunnels address this on Claude Platform. The feature became available on May 19, 2026, as a way to connect to MCP servers located in a developer's own private network, which is exactly where the maintenance server sits.

MCP tunnels launched as a research preview, and the engineer should weigh that status before the mechanics' daily routine depends on it.